Anthropic's token-saving updates to the Anthropic API were announced on March 13, 2025 for Claude 3.7 Sonnet. They consisted of cache-aware rate limits, simpler prompt caching and token-efficient tool use, and a new text_editor tool was introduced alongside them. According to Anthropic, the updates together would help developers process more requests within their existing rate limits and reduce costs with minimal code changes. The company said the features were available that same day to all Anthropic API customers.